Strict tool use caches one thing on the Claude API: the JSON schema of the tool. That cache lasts up to 24 hours since the schema's last use. Prompts are not stored, and neither are Claude's outputs. For zero data retention (ZDR), the feature's eligibility is listed as "qualified", and restrictions apply to Covered Models. These terms cover tools marked `strict: true`, the setting that makes Claude's tool inputs follow the tool's schema.